Outlines, flashcards and practice problems can all follow what a professor's past exams suggest matters most. In the law-student plugin from Anthropic's claude-for-legal GitHub repository, heavily weighted topics get more depth in outline-builder and more cards in flashcards, and irac-practice draws the subject areas of its IRAC (issue, rule, application, conclusion) practice hypotheticals from the forecast topics. The weights and topics that drive all three come from the `exam-forecast` skill.